Kwame is writing typed code for a tool that connects Claude Tag Bundles to Slack. His tool lets users pick either a single channel or a whole workspace, and he wants to know how the API's types represent that choice.

In the beta Claude Tag Bundle Targets API on the Claude platform, the type `BetaClaudeTagBundleTargetCreate` is a union of two types:

```
BetaClaudeTagBundleTargetCreate = BetaClaudeTagSlackChannelBundleTargetCreate or BetaClaudeTagSlackWorkspaceBundleTargetCreate
```

A value is one or the other. `BetaClaudeTagSlackChannelBundleTargetCreate` is the Slack channel variant, and `BetaClaudeTagSlackWorkspaceBundleTargetCreate` is the Slack workspace variant. The two members line up with the two places a Bundle can be attached through `POST /v1/organizations/claude_tag/bundles/{bundle_id}/targets`, a channel or a workspace. Kwame's code needs one branch for each of his users' two choices.